**Selecting every column but one**

On MySQL, PostgreSQL and Redshift, leaving one column out of a query means naming all the wanted columns, since those dialects lack an EXCEPT for column selection. Three other dialects have a shorter way. Snowflake writes `SELECT * EXCLUDE (column_to_exclude)`, Databricks SQL writes `SELECT * EXCEPT (column_to_exclude)`, and BigQuery writes `SELECT * EXCEPT(column_to_exclude)`. This comparison follows `references/sql-dialects.md`, the file of dialect notes kept by the data-context-extractor skill in the data plugin of Anthropic's knowledge-work-plugins GitHub repository.